**Secrets and destinations in Claude Managed Agents**

Two kinds of credential matter in a deployment of Claude Managed Agents (beta), and each should be confined narrowly.

The first kind belongs to your application, which must authenticate to the Claude API. The preferred method is a Workload Identity Federation rule enabled in a single workspace. An API key scoped to one workspace is the fallback when federation isn't an option.

The second kind is kept in a vault for the agent's use. An environment variable credential in a vault carries two settings to review. `injection_location` should be restricted to request headers only. The credential's own `networking` should be `limited`, naming only the hosts that the key is for. A key issued for a shipping service, for example, would list that service's host and nothing else. These credentials are not available with self-hosted sandboxes.

The credential's `networking` is easy to confuse with the environment's setting of the same name. The environment's `networking.type` governs what the agent can reach from a cloud environment. Set it to `limited` as well, and put only the hosts the agent needs in `allowed_hosts`. A create request that omits `networking` might get `unrestricted`, so include it every time.

The web tools have lists of their own. Each takes an `allowed_domains` allowlist, and the two are filled in by different questions. For `web_fetch`, ask which sites the agent needs, and list only those. For `web_search`, ask which sites you want results from.

A deployment therefore names destinations in three places: the environment, each environment variable credential, and each web tool.